The claude-tag-oncall plugin, which supplies oncall skills for @Claude in Slack, recognizes two data signals during an investigation and treats both as important. One is data already in hand: the alert's text, pastes from people, and bot posts. The other is connector access, meaning the admin-configured connections to outside tools that Claude can reach. The plugin has Claude read what it holds while it pulls the live signal through those connectors, rather than turning to one only after finishing with the other.